**The cleanup after the leaked key is replaced**

Gareth handles incident response. The leaked proxy credential for his company's Claude Code environment is revoked, its replacement works, and he is drafting the closing note.

The response to a leaked key for Claude Code's self-hosted Agent Proxy has one more step: rotating the saved credentials that apply to sessions in the key's environment. Gareth looks in two places:

* each Claude Tag bundle that applies to sessions in that environment
* each connector added without a bundle that reaches those sessions

For every secret and every OAuth sign-in saved there, he rotates it at the service that issued it. He then saves the new value, or signs in again. If the proxy's other files, Kubernetes Secrets, or cloud identity may be exposed as well, he switches to the exposed Agent Proxy machine response.